An auction house's engineer has a loop on a separate thread that keeps checking a server for new bids. Each update has to reach everyone in a video session hosted through a Linux program.

Zoom Video SDK calls on Linux must run on the GLib main thread, so the loop cannot send by itself. The Zoom plugin's command-channel example (anthropics/knowledge-work-plugins) provides `CommandHandler::SendToAllFromBackground()` for a polling thread, an HTTP handler or any other non-main thread. It is thread-safe because it internally uses `g_idle_add()` to schedule the send on the GLib main thread.

```cpp
void pollingThread(CommandHandler* cmdHandler) {
    while (running) {
        std::string data = fetchDataFromServer();
        if (!data.empty()) {
            cmdHandler->SendToAllFromBackground(data);
        }
        std::this_thread::sleep_for(std::chrono::seconds(3));
    }
}
```

This sample thread fetches data, sends it over the command channel (the session's custom messaging path) only when it is non-empty, and sleeps 3 seconds on each pass.